A beekeeping-supplies shop has a bookkeeper with the billing role who updates the price notes that its ordering agent remembers. Her Terraform changes to those notes go through. When the configuration also includes the agent's skill, her login can't even read it.

Role requirements differ among the Claude Managed Agents resources of the Anthropic Terraform provider on the Claude API. A login needs no developer role for memory stores (`anthropic_beta_memory_store`) and memories (`anthropic_beta_memory`). Skills (`anthropic_skill`) are stricter: a login needs at least a developer role, even for reading.

Switching to her own key wouldn't get around it. A personal key scoped to a workspace is limited by its owner's role too, including on skills and on reading environments. She can keep the memory resources in a configuration she runs herself, or obtain at least a developer role.